Only part of a self-hosted Claude Managed Agents server's settings belongs in the file used to test an MCP gateway. Take the `mcp` section and the `agent_identity` section, and bring `limits.mcp_call_timeout` along when the server has it set. Copy nothing else. Next, adjust `key_file` so it names the signing key's location on the computer where the test runs. That is typically something like `./agent-identity/signing-key.pem`, and `./compose/agent-identity/signing-key.pem` after a move into `compose`. The result is the settings file for `cma-server check-gateway`, for example `check-gateway.yaml`.